**Gateways that speak a cloud provider's protocol in Claude Security scans**

Some model gateways use the protocol of Amazon Bedrock, Google Cloud or Microsoft Foundry. The Claude Security plugin's GitHub Action handles them through extra inputs set next to `model_base_url`. A Google Cloud gateway takes a URL ending in `/v1`, a required key in `model_auth_token`, and `use_vertex: "true"` with `vertex_project_id` and `vertex_region`. Bedrock's protocol calls for `use_bedrock: "true"` plus `aws_region`, while Foundry's calls for `use_foundry: "true"`. Leaving out the key with a provider other than Google Cloud means the gateway receives the provider's credential.

```yaml
        with:
          model_base_url: https://{your-gateway}
          model_auth_token: ${{ secrets.MODEL_GATEWAY_KEY }}
          use_bedrock: "true"
          aws_region: us-west-2
```